**Memory rollback has no restore endpoint**

Claude Managed Agents memory stores (beta, persistent across sessions) provide no dedicated restore endpoint. A rollback takes two steps: retrieve the memory version you want, an immutable snapshot of an earlier change, then write its `content` back with memory update. If the parent memory was deleted, use memory create instead. The version must still be retained. In Python, for a live memory `mem` in `store` and a chosen `version_id`:

```python
version = client.beta.memory_stores.memory_versions.retrieve(
    version_id, memory_store_id=store.id
)
client.beta.memory_stores.memories.update(
    memory_id=mem.id, memory_store_id=store.id, content=version.content
)
```